**The `agent` setting in Claude Code**

The `agent` setting makes a subagent the default for Claude Code sessions in a project, so that each session runs as that subagent. Set it in `.claude/settings.json` to the subagent's name:

```json
{
  "agent": "code-reviewer"
}
```

If the `--agent` CLI flag is also present when you start Claude Code, the flag overrides the setting.